The development prerequisites for Anthropic's archived riv2025-long-horizon-coding-agent-demo, as listed in its ONBOARDING.md, are five items:

- The AWS CLI, configured with the `default` profile and access to the developer's AWS account.
- Docker with `--platform linux/arm64` build support, or Rosetta on Apple Silicon.
- Node.js and npm, which are needed for CDK and infrastructure.
- The `gh` CLI, authenticated to GitHub.
- Python 3.12+.